**Q: I thought the `ant` CLI paged for me. After I added `--format raw`, my Claude Tag listing got much shorter. What changed?**

The flag did. For lists in the Claude Tag API (beta, Claude Enterprise organizations only), the `ant` CLI normally requests further pages on your behalf, and the SDK's auto-paginating iterator does the same. In those cases `limit` is only the page size and doesn't cap how many results you receive in total.

With `--format raw`, as with cURL, you request each page yourself. Take `next_page` from the response, pass it unchanged as `page` on the next call, and continue until `next_page` is `null`. Dropping `--format raw` brings back the automatic paging.